"Engagement Context Missing" is the first symptom in "Common Drift and Breaks", the Contact Center troubleshooting guide of the Zoom plugin for Claude. The guide names three likely causes when a Zoom app lacks engagement context. The app may not be running in Contact Center context. SDK capabilities may be missing from `config`. The identity/context token path may be incomplete. These are listed as likely causes rather than certain ones.